*Asked by a prompt engineer:* A colleague told me the prompt behind Claude Sonnet 5.5 on claude.ai is a secret and that people only guess at it from chats. True?

**Answer:** Your colleague is mistaken. Anthropic publishes it. The system prompt (the standing instructions a model receives ahead of the conversation) that Claude Sonnet 5.5 uses on claude.ai and in the Claude apps appears in the Claude Platform release notes, in the system prompts area:

https://platform.claude.com/docs/en/release-notes/system-prompts/claude-sonnet-5-5

The address ends in the same string as the model's Claude API ID, `claude-sonnet-5-5`, which makes it easy to confirm you have the right version. Keep the scope in mind when you cite it: the page describes the prompt used on claude.ai and the Claude apps.